**Roughly twenty requests to price a candidate**

To learn what an untested mix of Claude model, effort level and thinking setting will cost to evaluate, send around twenty requests covering the workload's task types. Look only at acceptance by the Claude API, token counts and seconds. That small check supplies the price of each non-baseline configuration in a measured latency search, where many speed changes are compared with the current setup on an eval. The search plan also names which runs out first, money or time, and updates its price as each stage's real cost comes in.